**I keep seeing the word "AI-nization" attached to Rakuten. My impression is that they describe it as a pretty painless, nice-to-have add-on. Is that fair?**

That impression is mistaken on both counts. "AI-nization" is the name of Rakuten's company-wide AI strategy, under which the company moved from using Claude Code to accelerate software development to building AI agents that work alongside employees in every business function. Yusuke Kaji, Rakuten's General Manager of AI for Business, called it difficult and also necessary. Speaking with Anthropic about Claude Managed Agents, he said: "AI-nization is tough, but it is a required step to fully realize the potential of agentic systems." So Kaji acknowledges the difficulty, and he treats AI-nization as a requirement for getting the full potential from agents.